**If one of our Claude API keys ends up in a public repo, is there anything that stops a stranger from using it from their own machine?**

An IP allowlist limits where a leaked key can be used. Since November 5, 2026, you can set one up for your organization in the Claude Console, as a beta feature. Requests to covered services are refused when they come from an address that isn't on your list.

Entries can be IPv4 addresses, IPv6 addresses, or CIDR ranges (notation that describes a block of addresses), with up to 1,000 per organization. The protection applies only to covered services, so confirm which services the allowlist covers when you set it up.